# Incident review: the tutoring bot that forgot an entire lesson

**Setup.** A tutoring app ran each lesson on a Claude API message thread with Claude Opus 5.6. It used threshold compaction, the beta feature (`compact-2026-01-12`) that summarizes a conversation once input tokens hit a trigger, with the `compact_20260112` edit and `pause_after_compaction` set to `true`.

**Symptom.** Late in a lesson, the bot had none of the earlier conversation. No request had failed.

**Cause.** The handler saw `stop_reason` equal to `"compaction"` and opened a new thread from the block. That block's `content` was `null`. The API halts at the trigger whether or not it produces a summary, and it silently ignores a `null` block in a create request, so the thread began empty. Under the `compact-2026-09-04` beta header, the same create request would have returned a 400 error.

**Second bug.** When safeguards block the summary, `stop_reason` is `"refusal"`, so the old test would have missed that block altogether. The thread's usual after-refusal handling doesn't apply there, because nothing from the triggering request was stored.

**Fix (Python SDK).**

```python
block = next((b for b in response.content if b.type == "compaction"), None)
if block is not None and block.content is None:
    recover(response.stop_reason)  # the app's own function
```

`recover` picks among three paths:

- Repeat the request, reusing `previous_message_id` if it was a continue request. The API tries another summary call, which can fail too, for example when `tools` are present.
- Write the summary in the app, unless an async tool call is still running.
- Send the whole conversation without `thread`, a form that accepts `instructions`.

After a `"refusal"`, it prefers the second or third path, since an identical request might be refused again.